The Claude Tag session retention setting, which deletes inactive Claude Tag sessions in Slack and requires the Enterprise plan, shows up in two places: the **Retention period for Claude Tag sessions** row in **Organization settings > Data and privacy** and the **Retention policy** row in **Organization settings > Claude Tag**. When an Owner has finished Claude Tag setup and sees neither row, the organization doesn't have access to the setting.